The MCP client, the component through which application code communicates with a Model Context Protocol (MCP) server, is used at two points in an application that connects Claude to that server. First, the application asks the client for the list of available tools, so that it can send them to Claude. Later, when Claude requests a tool, the application uses the client again to execute it on the server.